**One-value fields as constants in the Claude SDKs**

Some required fields in the Claude API can hold a single value only. Earlier SDK versions gave each of them an enum type with one member. In the C#, Go, Java, PHP, and Ruby SDK versions that use API version `2026-10-21`, such fields are constants and those enum types have been removed. What travels over the wire is unchanged: the SDK sends and reads the same JSON.

**C# (v13).** A `required` property that used an enum in v12, such as `BetaManagedAgentsTextBlockType.Text`, is now a `JsonElement` set by the constructor. `TextBlockParam.Type` already worked this way. Almost every affected property is the `Type` of a class under `Anthropic.Models.Beta`, in `Agents`, `DeploymentRuns`, `Deployments`, `Dreams`, `Environments`, `MemoryStores`, `Sessions`, `UserProfiles`, and `Vaults`.

**Go (v2).** An enum type such as `BetaManagedAgentsTextBlockType`, with its constant `BetaManagedAgentsTextBlockTypeText`, gives way to a type from the `shared/constant` package. Here too `TextBlockParam.Type` was the existing pattern. Nearly all of the fields are the `Type` of a struct under `client.Beta`.

**The `ant` CLI (v2).** One flag is affected. On `ant beta:sessions:resources add`, `file` is the sole value that `--type` can take, so the CLI supplies it and the flag is optional. Scripts that still include `--type file` run as before.

The change applies to required fields. In C# and Go an optional field retains its enum even with a single possible value, as `BetaManagedAgentsGlobToolConfigParams.Type` does in C# and `BetaManagedAgentsBashToolConfigParams.Type` does in Go.